Steering the amount of thinking, rather than fixing a token budget for it, is how developers work with Claude Mythos 5.2. Earlier models offered a manual `budget_tokens` mode known as extended thinking. On Mythos 5.2 the model makes the decision, guided by the effort parameter, and a Claude API request that specifies no effort gets `high`. The name for this model-driven behavior is adaptive thinking, which is always on for Mythos 5.2.